A museum's ticketing and membership system was written fifteen years ago, and its maintainer wants an agent to port it module by module, running for hours, then write documentation for the new code. He asks which Claude model is meant for a project of that size and what it costs.

Claude Opus 5.6 is the Claude Platform model for complex projects, specifically long-running agentic coding and knowledge work. The port is the coding half, and the documentation is the knowledge-work half. The model ID to put in requests is `claude-opus-5-6`. Pricing is $4 per million input tokens and $20 per million output tokens, half the $8 and $40 rates of Claude Fable 5.2. A session with 2 million input tokens and 500,000 output tokens comes to $18. If an organization uses zero data retention, it should check the data retention requirements before it chooses Claude Opus 5.6.